**Checking something before I pick scopes: Zoom's `chat_message:write:admin` doesn't cover reminders or bookmarks, does it?**

Correct. In the Zoom plugin's `classic-scopes.md` list of Zoom's classic OAuth scopes, the APIs under `chat_message:write:admin` leave out the reminder, bookmark and scheduled-message APIs that appear under `chat_message:write`, the scope for the current user's messages.

The admin scope views and manages all users' team chat messages, and it has ten associated APIs: Send a chat message, Update a message, Delete a message, React to a chat message, Get a message, Get a forwarded message, Mark message read or unread, Send a chat file, Upload a chat file, and List user's chat messages.